**Requirements: a plugin loader that respects preserved thinking**

Scope: an agent on the Claude API using Claude Fable 5.1, whose plugins reconnect and sometimes report revised tools. Preserved thinking ties each `thinking` block to the `tools` set in force when it was produced, so rewriting that set invalidates later reasoning.

**R1.** The loader must not expect `tool_addition` alone to update a description. Under the `mid-conversation-tool-changes-2026-07-01` beta it works by reference and cannot say "same tool, new text". A plugin that re-lists its tools on reconnect has no natural append-only form there either.

**R2.** Where the `inline-tools-2026-09-15` beta is available, the loader sends the changed definition by value.

**R3.** Where it is unavailable, the loader stores each tool's text when the conversation starts and replays that copy until the conversation ends. The text may be stale, but it stays valid, and this is the recommended default.

**R4.** A strictly append-only alternative to R3 is permitted: declare the revision under a new name with `defer_loading: true`, announce it through `tool_addition`, and withdraw the old name through `tool_removal`.

**Acceptance test.** Replay recorded conversations that include a reconnect, with the preserved-thinking field set to `drop_block` (discard mismatched blocks). The field enforces the check only on the request that carries it, which leaves production traffic alone. It must not be merged into production code before the history-edit fixes have landed.

**Pass criterion.** The replay shows no `prefix_binding_mismatch` entries, the sole metric for harness edits. Any `model_binding_mismatch` entries come from a separate check, triggered when a conversation moves to a model unable to read a block. Count them in their own total and report them as lost reasoning.